**An agent's `model` field**

`model`, on an agent in the example response from List Agents (`GET /v1/agents`) in the Claude API's Managed Agents beta, is a JSON object and not a bare string. It contains the model `id`, here `claude-opus-5-5`, a nested `effort` object with `type` set to `low`, an `inference_geo` field, and `speed` set to `standard`.

```json
"model": {
  "id": "claude-opus-5-5",
  "effort": {
    "type": "low"
  },
  "inference_geo": "inference_geo",
  "speed": "standard"
}
```